The **Skill and plugin security scanning** switch in the in-app configuration window of Claude Desktop on third-party (3P) turns on skill scanning, which checks user-added skills and plugins for signs of malice. It is under **Capabilities**. After turning it on, click **Apply Changes**, and the setting takes effect once the app relaunches. In versions before Claude Desktop 20.10192.0, the same switch carries the name **Scan user-created skills**.